**Q: I'm the admin who just finished setting up Claude Models on Google Cloud (Anthropic managed). My developers know the Google Cloud project ID. Is there any other identifier I should hand them?**

Yes, give them the workspace ID. Anyone who calls Claude Models on Google Cloud (Anthropic managed) has to have it.

You'll find the workspace ID in the Claude Console. Click **Open Claude Console** on the Claude page in the Google Cloud console, locate the ID, copy it, and share it with your team. Passing it along matters because only `roles/claude.admin`, among the predefined IAM roles, opens the Claude Console. A developer with just `roles/claude.user` can't open it to look the ID up.